An agricultural analytics company tags its Claude API requests with a team label. When one group points the `ant` CLI at Claude Models on Google Cloud (Anthropic managed), the label stops being sent, although the scripts set it exactly as before.

The scripts rely on `ANTHROPIC_CUSTOM_HEADERS`, the environment variable that, in the latest version of `ant`, adds one `Name: value` HTTP header per line to API requests. On Claude Models on Google Cloud (Anthropic managed), the CLI ignores that variable. Custom headers are therefore unavailable for those calls, and rewriting the value will not change the outcome.

The group should plan its Google Cloud workflow without depending on such headers from `ant`. To see what a given command actually sends, a developer can add `--debug`, which prints the request's headers to stderr.